A junior bookkeeper at a subscription media company keeps starting to match balances, then finds that entries are missing and has to redo the work. She wants to know what must be in place first. The close-management skill in Anthropic's finance plugin has a five-level dependency map of month-end tasks, and its Level 2, which depends on completion of Level 1, names an input for each of six tasks.

Bank reconciliation needs the cash entries and the bank statement. Revenue recognition needs billing/delivery data finalized. The accounts receivable (AR) subledger reconciliation needs all revenue/cash entries, while the accounts payable (AP) subledger reconciliation needs all AP entries/accruals. Foreign exchange (FX) revaluation needs all foreign currency entries posted, and the remaining accrual journal entries need a review of all source data. She checks the listed input before she begins each task.